**Q: I assumed the Skills Over MCP group only writes spec text. Does it produce anything else, and why would it need to?**

Spec text is one of three outputs. The Skills Over MCP Working Group produces specification extensions, reference implementations, and coordination artifacts.

The reason is that solutions for carrying agent skills (rich, structured instructions for agent workflows) over the Model Context Protocol (MCP) reach into four areas: the protocol spec, the registry schema, SDK implementations, and client behavior.

Touching an area isn't the same as controlling it. The Registry WG owns the registry schema, and the skills group only contributes requirements to it. For clients, the skills group can document patterns but can't require specific behavior.